Suppose a podcast-production tool built on the Claude API gets two calls in one response: a quick guest-bio lookup and a transcription that takes minutes. The developer holds both answers until the transcript is done, so the agent goes silent.

Async tools on Claude Platform fit this, because some of several parallel calls can be async. On a model that supports async tools, the application answers both calls in one message and marks only the slow call as still running:

```json
[
  {"type": "tool_result", "tool_use_id": "toolu_01", "content": "Guest bio found."},
  {"type": "tool_result", "tool_use_id": "toolu_02", "content": "Transcription is still running.", "status": "running"}
]
```

The transcript follows later as a second result for `toolu_02`. Only a custom tool that the request defines can be async. The wait tool, which lets Claude wait for a result, belongs in `tools` from the first request: `{"type": "wait_20261101", "name": "wait"}`. Claude can call risky tools meanwhile, so any approvals are enforced in application code.